# Patch releases compared with full upgrades in self-hosted Claude Managed Agents

How much work an upgrade of self-hosted Claude Managed Agents takes depends largely on whether it includes a migration. A migration is a change to the database schema that can't be reversed.

## Moving to 0.20.0 from an earlier release

This upgrade has a migration, and two planning needs follow. The first is a maintenance window, because the server is down while the releases are switched. The second is a backup, because restoring one might be the only way to roll back. A restore discards whatever was written after the backup was made.

The backup commands depend on `age`, an encryption tool, at version 1.4.0 or later. Install it on the machine that runs the upgrade, next to the new release's `.tar.gz` archive.

## Applying a patch release

In a patch release, only the third number of the version changes, and there is no migration. The operator can skip the backup. The release-specific change lists, labelled by starting release such as "From 0.18.0", can be skipped too. A Kubernetes deployment gets one more allowance: its servers can stay running during the patch. That allowance is specific to Kubernetes.

## What the changelog is for

The new archive contains `CHANGELOG.md`, which records less common changes release by release. Read the entry for every release later than the installed one, and watch for security fixes that call for replacing keys. Treat the changelog as a record of changes only. For the steps of the upgrade, follow Anthropic's documented upgrade procedure instead of the one in the changelog.